**I listed my `SKILL.md` in the `skills` part of my Claude Code plugin manifest and got "path is a file". Isn't the skill that file?**

Not quite. In a Claude Code plugin, a skill is a directory, and `SKILL.md` is the file that lives inside it. When a `skills` entry in the manifest, `plugin.json`, names the file itself, Claude Code reports:

```text
path is a file; skills entries must be directories containing SKILL.md
```

Edit the entry so it ends at the folder that contains `SKILL.md`. If it currently reads `./skills/my-skill/SKILL.md`, for example, drop the file name and use `./skills/my-skill`. Manifest paths are relative to the plugin root and begin with `./`.